Code that counts tokens before calling Claude should be ready for an image rejection during the count itself. `messages/count_tokens` mirrors the Messages API on this point, so the embedded image block is turned away at count time in just the way message creation would turn it away. This applies when the block carries the setting `"oversized_image": "error"`.